**Q: Orders and shipping in the single-agent-loop-kit support-desk example: separate or combined? Why?**

Combined. The 2026-10-08 audit of the support-desk example in anthropics/single-agent-loop-kit gave both subagents a merge verdict with high confidence, written as `merge:shipping` for orders and `merge:orders` for shipping.

The reason was how tightly the two are coupled. Shipping never runs without orders right before it: the audit's coupling map showed orders followed by shipping in 96 of 96 shipping traces. Shipping also depends on the tracking id that orders returns. The audit cited `shipping.md:3-4` alongside the trace evidence, and described the shipping row as the "same pair, seen from the other side," capitalized in its table as a one-line reason.